**A limit for integrations on the older user profile betas**

Integrations that still call the Claude API under the legacy `user-profiles-2026-03-24` beta header, or under the legacy `user-profiles-2026-08-18` one, run into a limit when updating a user profile, the record of an entity that a platform serves. They cannot send the object describing that entity in the platform's own terms, because neither header accepts it. The excluded body parameter is `external_user_details` on Update User Profile, `POST /v1/user_profiles/{user_profile_id}`.